A university library's systems administrator, Tobiah, has fixed a mistake in an add-on that his organization owns. He wants to send out the corrected files and needs to know whether colleagues will receive them straight away.

The call he needs is Create Plugin Version, part of the beta organization Plugins API on the Claude platform:

```
POST /v1/organizations/plugins/{plugin_id}/versions
```

This endpoint adds a version to an organization-owned Plugin by uploading the new version's files. Tobiah puts his Plugin's ID in place of `{plugin_id}` and uploads the corrected files.

Whether colleagues get the fix depends on one condition. The served version is the one that members of the organization receive, and a newly created version takes that role unless the Plugin's served version has been pinned. If nothing is pinned, Tobiah's upload becomes what members are served. If the served version has been pinned, his upload is added but does not become the served version.